The create-cowork-plugin skill, part of Anthropic's knowledge-work-plugins repository, has a best practice named "Clear trigger phrases" that covers how a plugin's components are described. A skill's description should include the specific phrases that users would say. An agent's description should include `<example>` blocks, which show the conditions that trigger the agent. The description of create-cowork-plugin itself follows the first rule, listing phrases such as "create a plugin", "build a plugin" and "scaffold a plugin".